**`read_network` in the Claude Messages API browser toolset**

`read_network` is a tool in the browser toolset of the Claude Messages API, and its input type is `BrowserReadNetworkInput`. It returns the network requests recorded since the driver attached to the tab and since the last read. Each request takes one line, and the recorded details are method, URL, status, MIME type and timing. One caveat applies: for a tab that predates the attach, an empty result does not mean that the tab had no traffic.

```
name: "read_network"
toolset_name: "browser"
input: BrowserReadNetworkInput
```